**Who does which job? A responsibility table for the two MCP tunnel install modes**

Anthropic's Helm chart for MCP tunnels on Claude Platform, a research preview feature, divides the work between the chart and its operator according to one value, `setup.enabled`. With programmatic access, a setup component does the credential work through Workload Identity Federation. With `setup.enabled: false`, which fits when you prefer not to configure that federation, the work moves to you.

| Job | Programmatic access | `setup.enabled: false` |
| --- | --- | --- |
| Supplying the tunnel token and certificates | Setup component | You |
| API calls made by the chart | Made by the setup component | None |
| Cert-renew CronJob | Present | Absent |
| Renewing the server certificate | The CronJob | You, signing with `data/ca.key` |
| Giving the proxy its tunnel domain | The chart injects a `-tunnel-domain` flag from the Secret | You set `gateway.config.tunnel_domain` |

Two rows need a closer reading. Renewal in manual mode depends on the CA's private key, `data/ca.key`, so that file belongs somewhere durable and secure long after the install is finished.

The domain row also decides where you look the domain up. In manual mode you copy it from the tunnel's detail page in the Claude Console before installing, because `gateway.config.tunnel_domain` is required there. With programmatic access you leave that key alone, but you still need the domain to verify the deployment. The cluster can tell you:

```bash
kubectl -n mcp-tunnel get secret mcp-tunnel \
  -o jsonpath='{.data.tunnel-domain}' | base64 -d
```

The Console shows it as well. Open `platform.claude.com/workspaces/default/resources/mcp-tunnels`, choose the workspace that holds the tunnel in the sidebar's workspace picker, and open the tunnel's detail page.